A technical writer has been asked to give her team's automated reviews a consistent layout: verdict first, long material folded away. She finds a model in the `review-pr-ci` command of Anthropic's claude-cookbooks repository, which supplies a Markdown template for the review body that it posts to GitHub.

The template opens with a "PR Review" heading, a Recommendation and a short Summary:

```markdown
## PR Review

**Recommendation**: APPROVE | REQUEST_CHANGES | COMMENT

### Summary
[1-2 sentence overview of what this PR does]
```

Two collapsible `<details>` blocks follow. The first is titled with `<summary>Actionable Feedback (N items)</summary>` and lists specific items that need attention. The second is titled with `<summary>Detailed Review</summary>` and holds the longer analysis, which the command's guidelines place there to reduce noise. The Recommendation names one of three outcomes, and the Summary runs one to two sentences.